**Allowlisting a font origin in an MCP App also permits its code**

An origin that an MCP App developer allows only for its fonts gains more than font access: it is added to the `script-src` and `style-src` directives too, and so it can serve executable code to the widget that Claude renders. The test for each entry is therefore whether the origin is trusted to serve code. The field that behaves this way is `resourceDomains`, set in the UI resource's `_meta.ui.csp` object. This TypeScript fragment lists only Claude's font origin:

```ts
_meta: {
  ui: {
    csp: { resourceDomains: ["https://assets.claude.ai"] },
  },
},
```